**`poll_status` on a federation issuer**

`poll_status` is an object included on the issuer in the example response of List Federation Issuers, the Claude API endpoint `GET /v1/organizations/federation_issuers` that lists an organization's federation issuers. It has three fields: `consecutive_failures`, shown as a number, and `last_fetched_at` and `next_poll_at`, both shown as timestamps.

```json
"poll_status": {
  "consecutive_failures": 0,
  "last_fetched_at": "2019-12-27T18:11:19.117Z",
  "next_poll_at": "2019-12-27T18:11:19.117Z"
}
```